**Seeing views and reuses of Claude artifacts**

An owner of a Claude organization may want to know whether artifacts on Explore are being viewed or reused by others. The artifact section of Analytics > Claude Chat lists creation figures, such as daily artifact counts and top users. For views and reuses, the owner goes instead to Organization settings > Artifacts and looks at Explore usage.